Suppose a Mac user works in Ghostty, but clicking a Claude Code deep link, a `claude-cli://` URL, brings up Terminal.app. Running `claude` a single time in Ghostty corrects this, and the following link opens in Ghostty. The same fix works for iTerm2, kitty, Alacritty, and WezTerm, because on macOS Claude Code remembers which terminal hosted the latest interactive session and reuses it for deep links.